A payments manager at a fashion retailer hears that the company may add an AI assistant to its mobile app. Her first question is whether it will replace the checkout system her team spent years tuning.

The shopping agent in Anthropic's commerce blueprint does not take over payment. It lives inside a company's app or website, and the blueprint supplies integration points, the places where the agent connects to existing systems, for five areas: catalog, cart, checkout, customer preferences and order history.

Payment is left to the company. The retailer can keep its existing checkout or use an agentic payments provider. In her case, the agent would build the cart during the conversation and hand it to checkout, and her team's current system would process the payment.